The morning after a registry change, a help desk technician gets two complaints from Windows users: no file downloads from remote hosts, and WSL sessions won't start. He finds `limitted` in the machine policy (`HKLM`).

That typo in Claude Desktop's `remoteFileDownloads` key (5.1231.0 or later) explains both. The key chooses which files users can download from an SSH host or a WSL Code session. Claude Desktop treats a mistyped value as `none`, so nothing downloads. On Windows, a mistyped value in a machine policy also makes Claude Desktop refuse WSL sessions, even where machine policy sets `disableWslSessions` to `false`.

He corrects the spelling to `limited`. Letter case is ignored, so `Limited` or `LIMITED` would also work. The valid values are `limited`, `all`, and `none`, and a new value from device management applies without a relaunch.